**Q: One of our linked organizations never handles health data, yet it still has no Enterprise Frontier Safeguards access. How do we fix that?**

Answer the question about protected health information (PHI) for that organization. In the Verification Portal (portal.anthropic.com), go to the end of the **Enterprise Frontier Safeguards** page, click **Change**, and answer it. If **Change** or the question doesn't appear, ask your Anthropic account team.

Companies with both a Business Associate Agreement (BAA) and Legacy Zero Data Retention should check Anthropic's BAA guidance for this beta feature first. Their current organization might already hold PHI, so they shouldn't answer **No** for it, and they should contact the account team about running Enterprise Frontier Safeguards in a new organization.